To cut the surplus turns that arise when Claude Fable 5.1 calls independent tools one at a time, ask it to work out privately what it needs and then request all the non-dependent items at once. One sentence is enough, and its position is the end of the request being sent. This applies to custom coding agents, bash-and-editor harnesses and computer use on the Claude API. The wording of this batching nudge is:

```text
First privately list what you need next; then request every item that doesn't depend on another's result in this one response.
```